**Why a helper script or AWS profile from the console may not apply**

Suppose an admin fills in **Helper script**, **AWS profile name**, **AWS config directory**, **GCP credentials file path**, or **OTLP headers helper script** in the Enterprise Admin Console, and one developer's Claude Code terminal session doesn't pick up the value. The same computer also skips the `hooks` and `statusLine` entries in the console's Claude Code JSON. One requirement is shared by all of these settings: each applies only on a computer that accepts the organization's commands.